**My understanding is that in the Zoom Windows Meeting SDK you ask the meeting service for a feature's controller object. Have I got that right?**

Yes. The first step of the pattern described in the Zoom plugin's Windows Meeting SDK architecture guide, from Anthropic's knowledge-work-plugins repository, is to obtain the controller from the meeting service, an `IMeetingService`, with a call shaped like `meetingService->Get[Feature]Controller()`. A controller is the object whose methods operate one meeting feature. Audio, chat and video each have their own getter:

```cpp
IMeetingAudioController* audioCtrl = meetingService->GetMeetingAudioController();
IMeetingChatController* chatCtrl = meetingService->GetMeetingChatController();
IMeetingVideoController* videoCtrl = meetingService->GetMeetingVideoController();
```

The guide calls this step the singleton pattern.